**Quickest way to try a plugin I'm still editing in Claude Code?**

Start Claude Code with the `--plugin-dir` flag and the path to your plugin folder. For a plugin named `expense-reports`, run this from the folder's parent:

```bash
claude --plugin-dir ./expense-reports
```

The session opens with the plugin loaded straight from your working copy. Two checks follow. First, look for your skills, which appear with the plugin's name as a prefix: a skill called `file-expense` shows up as `/expense-reports:file-expense`. Second, if the plugin bundles an MCP server in its `.mcp.json` file, type `/mcp` to see that server's connection state. This covers Claude Code only, so test claude.ai and Cowork separately if your users work there.